When a Python MCP server calls out to an external service, that call needs error handling, with no external call left uncovered. The message produced on failure has to be clear, has to be actionable, and has to be educational. Both rules come from the Quality Checklist in the Python MCP Server Implementation Guide, part of the mcp-builder skill in Anthropic's anthropics/skills repository, where they are listed under Implementation Quality.